A 404 while adding someone to a Claude Enterprise group is the response for a user who belongs to none of the enterprise's organizations. A 400 can have either of two causes: the person is in the group already, or the group has `source_type: "scim"`, meaning the identity provider manages who belongs to it. These status codes come from the Admin API's add-member request, `POST /v1/organizations/rbac_groups/{rbac_group_id}/members`.